Teams that both sell and buy build their playbook in two passes. The first covers sales-side and fills `### Sales-side playbook`; the second, for purchasing-side, is started later with this command:

```
/commercial-legal:cold-start-interview --side purchasing
```

A team on only one side needs a single pass, which writes to that side's subsection and leaves the placeholder pointer in the unused one. This is how Part 2 of the cold-start interview works in the commercial-legal plugin of Anthropic's claude-for-legal repository.